**Qualified ZDR eligibility of structured outputs**

Qualified eligibility is the zero data retention (ZDR) status of Claude's structured outputs, and restrictions apply to Covered Models. Prompts and responses aren't retained beyond the API response, with exceptions when a model's own data retention requirements apply or when retention is needed to comply with law or combat misuse. The JSON schema is handled separately: it is cached for up to 24 hours since last use. Strict tool use (`strict: true` on tools) runs through the same grammar pipeline, so these terms cover it as well.